A platform administrator already sends Claude Code telemetry to her company's SIEM, the system where the security team investigates events. She never opted in to logging what people type, so none of that text appears there. Now she plans to connect Claude Cowork and expects the same result.

The defaults differ. Anthropic Deputy CISO Jason Clinton's guide to agentic AI states that prompt content is included in Claude Cowork's OpenTelemetry output by default, whereas in Claude Code it is opt-in. Once she configures the OTLP endpoint in Claude Cowork's Organization settings, prompts arrive along with the tool invocation records. The guide's advice concerns timing: if a retention or privacy review has an opinion about prompt content in the SIEM, that review should happen before the stream is turned on.